A release manager sees that an agent's settings must be written before any pull request exists, and he wonders what goes in the number field until then.

In the multi-agent-swarm plugin for Claude Code, `commands/launch-swarm.md` creates the settings file during swarm launch with a heredoc, starting with `pr_number: TBD` and `enabled: true`:

```bash
cat > "$WORKTREE_PATH/.claude/multi-agent-swarm.local.md" <<EOF
---
agent_name: $AGENT_NAME
task_number: $TASK_ID
pr_number: TBD
coordinator_session: $COORDINATOR_SESSION
enabled: true
dependencies: [$DEPENDENCIES]
additional_instructions: "$EXTRA_INSTRUCTIONS"
---

# Task: $TASK_DESCRIPTION

$TASK_DETAILS
EOF
```

Once the pull request is created, the placeholder is replaced. `sed` rewrites the `pr_number` line into `temp.md`, and `mv` moves that file over the original settings file:

```bash
sed "s/^pr_number: .*/pr_number: $PR_NUM/" \
  ".claude/multi-agent-swarm.local.md" > temp.md
mv temp.md ".claude/multi-agent-swarm.local.md"
```

From then on the file carries the real number in place of `TBD`.